**Q: Just created the EFS workspace. How do I check it came out right?**

Go to the Workspaces page of the Claude Console (https://platform.claude.com/settings/workspaces) and open the workspace's side panel. Find the field labeled **Case review by**. For a workspace with Enterprise Frontier Safeguards (EFS) on, it should show one of two values: **My organization** or **My organization (approved user profiles only)**. Either one passes the check. That field is only the first part of verification on Claude Platform. You also confirm that the bucket change took effect before sending real traffic, and you hold test requests until Anthropic approves your first user profile.